**Telemetry fan-out in the Claude apps gateway**

Telemetry fan-out is how the Claude apps gateway, the self-hosted service between Claude Code clients and a model provider, relays usage data to an organization's observability destinations. It uses the OpenTelemetry Protocol over HTTP (OTLP/HTTP) and handles both protobuf and JSON encodings. Each export is stamped with identity. OTLP/gRPC is not supported; HTTP is the only OTLP transport.